Librarians at a city library search the internal catalog through Claude, and the developer who built the integration wants to know whose key covers the actual lookups and answers. She has been hunting for a rule specific to the private connection.

That connection is a Claude Enterprise MCP tunnel, which carries MCP requests from Anthropic to servers in the library's network. MCP requests and responses sent through it follow the encryption key coverage of the Claude product that sends them. To answer her question, she identifies which Claude product the librarians use and looks up that product's key coverage.

The tunnel's own records are a separate matter. With customer-managed encryption keys, the organization's key encrypts tunnel names and certificate authority (CA) certificates added while it is active, and Anthropic's key encrypts token names, certificate fingerprints, and connector URLs.